A homework-help app that lets Claude run code builds a legend by looking up a color for each model name in its usage data. Since the report moved to `GET /v1/organizations/analytics/usage`, the lookup crashes on rows that have no name.

Those rows are expected. The Usage and Cost Analytics API (beta) reports code execution as usage rows with `model: null`. The legacy usage report, `/v1/organizations/usage_report/messages`, excluded code execution altogether, so the old code never met such a row. The lookup needs a branch that handles a null model.

The move brings two new metrics as well. Usage rows carry `requests`, a count that the legacy report lacked, and `total_tokens`. In the Python SDK they are read as `row.usage.requests` and `row.usage.total_tokens`, and either name can be passed to `order_by` on the usage endpoint to rank the rows.